Hannah manages IT for a construction company. She added the team's issue tracker to Claude Desktop without registering anything with its vendor, and now plans to add Box for site drawings and Google Cloud for the data team. She wonders whether these will be equally hands-off.

They won't be. As managed MCP servers in Claude Desktop, Google Cloud and Box each need an OAuth client that the administrator registers, and also that client's secret. For this kind of server, Hannah registers an OAuth client at the identity provider with redirect URI `http://127.0.0.1:53280/callback` and obtains its client secret. On the **Connectors** page of the Enterprise Admin Console, she sets the entry's **OAuth** menu to **Bring your own client** and fills in **Client ID**, **Authorization server**, and the secret in **Client secret** or **Client secret helper script**.